Every parameter left optional in a structured outputs schema roughly doubles part of the state space of the grammar that the API compiles from it. Moving parameters into `required` therefore simplifies a schema on Claude Mythos Preview and models numbered 5.5 or lower. A good candidate is one that always has a reasonable default, which Claude can then supply explicitly. This remedy suits two situations: hitting the optional-parameter limit (24 per request) and receiving `Schema is too complex for compilation.`